An IT administrator named Ngozi updates her company's list of permitted network addresses whenever an office moves, and she tracks staff requests for third-party integrations in a shared document. She'd prefer that her PHP automation scripts handle both.

Anthropic PHP SDK version 1.19.0, released on 2026-12-09, added what she needs. It brought support for reading and replacing the IP allowlist, so a script can read the current list and then replace it with an updated one. For integrations, it added Connectors, Connector Requests and Connector Request Blocks to the Admin API.

The release also added endpoints for Claude Tag Bundle repositories and plugins, which matter if her company uses Claude Tag. Ngozi should upgrade her scripts to version 1.19.0 or later before using any of these.